**Where the IDs come from: agents, environments and sessions in the `ant` CLI**

Every Claude Managed Agents session started from `ant`, Anthropic's CLI for the Claude API, needs two identifiers going in and produces a third coming out. The agent ID and the environment ID name resources that were provisioned beforehand. The session ID names the run itself. The resource commands below carry the `beta:` prefix, which makes `ant` set the right `anthropic-beta` header automatically.

How you find the first two IDs depends on how the resources were made. When they are defined as files and synced with `ant apply`, the IDs are recorded in `claude-lock.json`. Its `resources` object has one key per file, spelled exactly as the plan prints the path, and the `id` field under that key holds the identifier:

```sh
AGENT_ID=$(jq -r '.resources["./agents/summarizer.md"].id' claude-lock.json)
ENV_ID=$(jq -r '.resources["./environments/cloud.yaml"].id' claude-lock.json)
```

An agent can also be provisioned once without `ant apply`. In that case `ant beta:agents create <<'YAML'` reads a YAML body from stdin, and later changes go through `ant beta:agents update --agent-id ... --version N`. The bookkeeping then falls to you: you keep track of the IDs yourself. An agent created this way cannot be adopted by `ant apply` afterwards, and a file describing it creates a second agent.

The third ID arrives in the response to `ant beta:sessions create`. The `--transform` flag extracts a field by GJSON path, so `--transform id -r` leaves only the bare ID for a shell variable:

```sh
SID=$(ant beta:sessions create --agent "$AGENT_ID" --environment-id "$ENV_ID" --title "Task" --transform id -r)
```

The two flags are named differently: the agent goes in `--agent`, and the environment goes in `--environment-id`.